A developer who uses skills programmatically may need to track their versions and may want to build a custom agent around them. Anthropic's skills guide, "The Complete Guide to Building Skills for Claude," points to a different tool for each job. Custom agents are built with the Claude Agent SDK, which works with skills in the Claude API, while versioning and management happen in the Claude Console.